**Q: I set `fail-on-unpinned-autoexec: true`, got a "pin-state not assessed" warning on an entry, and the job still passed. What happened?**

The pin check could not read that entry's configuration. In the scan-plugins action (anthropics/claude-plugins-community), the static check for unpinned MCP launchers checks each entry out with symlinks as plain files and no LFS smudge, so it reads only file content of the pinned commit. If the entry's `.mcp.json`, `plugin.json` or `.claude-plugin` folder is committed as a symlink, or a manifest is stored through git LFS, the check does not follow or fetch it. The entry then gets the `pin-state not assessed` warning and `assessed: false` in the `pin-scanned` output. That case does not fail the job, even with `fail-on-unpinned-autoexec: true`. To block such entries, gate on `assessed` yourself.